**Q: I assumed a sub-agent inherits the chat so far. The user named the company three messages ago, so my researcher already knows it, right?**

No. In the Claude Agent SDK for Python, a sub-agent does not see the conversation history. It runs in an isolated conversation, and the only thing it gets from the main agent is the prompt passed to `Task`, the tool used to invoke it. The main agent is the one that sees all of the history. A detail from earlier in the chat therefore has to be written into the `Task` prompt, as the company name is in this call from the Agent SDK workshop's briefing demo:

```
Task(subagent_type='researcher', prompt='Find Tinplate Merchant Systems recent product announcements and Q4 financials')
```